`anthropic-version` and `anthropic-beta` are the two optional headers accepted by the beta Archive a Memory Store endpoint for Claude Managed Agents on Amazon Bedrock, `POST /anthropic/v1/memory_stores/{memory_store_id}/archive`. The first is a string, and the second is an array of AnthropicBeta values. The example curl request for the endpoint sets them with these arguments:

```bash
-H 'anthropic-version: 2026-10-21' \
-H 'anthropic-beta: managed-agents-2026-04-01'
```